**Got my database rows as a Python list. How do I package them for the script Claude is running?**

Pass them as a string, here JSON text, in the `content` of a `tool_result` block inside a user message. This is how a client answers a programmatic tool call on the Claude API, meaning a call made from Claude's code through the code execution tool (`code_execution_20260120` or later). In Python the message looks like this:

```python
{
    "role": "user",
    "content": [
        {
            "type": "tool_result",
            "tool_use_id": "toolu_def456",
            "content": '[{"customer_id": "C1", "revenue": 45000}, ...]',
        }
    ],
}
```

Set `tool_use_id` to the `id` of the programmatic `tool_use` block you are answering. The string goes back to the running code, which can parse it with `json.loads(...)`. This message can contain only `tool_result` blocks.